Most of what Claude offers works when you access it through Microsoft Foundry, but a design that leans on certain APIs will not carry over. Switching the deployment between Hosted on Azure and Hosted on Anthropic doesn't help with these, because they are unsupported on Foundry as a whole. Six of them are Claude Managed Agents, the Advisor tool, and four APIs: the Models API, the Admin API, the Message Batches API and the Compliance API.